**My self-hosted Claude Managed Agents server is up. Is that enough for an agent to edit files and run commands, or is there another process to start?**

You also need a worker. `cma-server` serves the API and runs the agent loop, but it never runs an agent's shell or file tools. Workers do that: they are programs that take work from the server and execute those tools in your sandboxes. They get work by polling the server.

A worker takes one of two forms, an `ant beta:worker` command or an SDK worker. The worker doesn't isolate the agent's `bash` shell, so one that you start yourself belongs in a disposable container or VM that holds nothing you need to protect.